**Q: Ran the review queue command in the legal-clinic plugin, but our clinic never picked a formal queue. What should happen?**

The supervisor-review-queue skill in Anthropic's Claude for Law School Clinics plugin begins by checking the supervision style in `~/.claude/plugins/config/claude-for-legal/legal-clinic/CLAUDE.md`. If the style is not "formal review queue", the skill instructs Claude to explain three things: the clinic is set up for flags or lighter-touch supervision, no formal queue exists, and switching means editing that file. Its template for the reply reads:

```
The clinic is set up for [flags/lighter-touch] supervision — there's no formal queue. [Professor] reviews through [the clinic's existing structure]. To switch to a formal queue, edit CLAUDE.md → Supervision style.
```

Only when the formal queue is enabled does the skill read the clinic's flag triggers and proceed with the review workflow.